A professor notices that student drafts use defined terms inconsistently and cite the wrong section numbers. Checking tools exist in other parts of the toolkit, but he doesn't want students treating the results as final.

The cross-plugin checks step of `/legal-clinic:build-guide`, in the legal-clinic plugin of the anthropics/claude-for-legal repository, offers to wrap skills from other plugins in supervision. It mentions defined-terms checks, document consistency, section references and research verification. The student runs the check, the output flags uncertainty for the supervisor's review, and nothing goes out without the supervisor's sign-off.

For each skill the professor names, Claude is told to record three things: the skill name, when students should use it, and which supervision wrapper applies. The wrapper options are always reviewer, only when flagged, and never without supervisor. These entries go into the practice-area guide that student-facing skills read.